The compliance skill in Claude for Financial Advisors, a Claude Cowork plugin for financial professionals, writes or reviews client-facing messages and materials to the SEC rules that govern investment advisers. The formats it covers include emails, letters, newsletters, social posts, website copy, presentations, reports and proposals. It can produce new material or examine material that already exists. The plugin is not investment, legal, or tax advice.